A team behind a support-ticket router has just finished a test set that scores routing quality. They also hold a shortlist of Claude API savings ideas from an earlier review and wonder how to put the new tests to work.

With an eval in place, there are two routes. The first stays inside the `/claude-api cost-optimize` workflow, whose validation loop measures the existing shortlist against the eval: one change at a time, kept or reverted on the result. The second uses a different subcommand:

```
/claude-api hillclimb
```

Given the goal "Cut cost per request", `/claude-api hillclimb` runs its own search. The difference is where the candidates come from. The team picks the first route to learn what its listed levers (cost-reducing techniques) really save, and the second to have a search run toward that goal.